**The Razorpay Plugin for Claude**

Razorpay has a plugin listing in the Claude marketplace on claude.com, at https://claude.com/marketplace/plugins/razorpay. Its tagline reads "Turn Claude into your Razorpay Dashboard Assistant", and its purpose is to let a merchant reach their Razorpay merchant data directly from Claude. The page offers an "Add to Claude" link.

The plugin works through natural conversation. A merchant can query four core kinds of record: payments, orders, refunds and settlements. Four further activities are also supported: tracking QR code transactions, monitoring payment links, reviewing payout history and generating settlement reconciliation reports. The listing says that all of this happens "without leaving your AI workflow."

The listing also makes a claim about results. It says that the plugin transforms Claude into an intelligent merchant dashboard that retrieves real-time business insights. In the listing's account, those insights help merchants understand payment trends and reconcile transactions faster, with less friction.

These abilities rest on a set of named tools. The Razorpay plugin lists 24 of them, and every name starts with the prefix `fetch_`. They cover seven areas:

- payments
- orders
- payment links
- QR codes
- refunds
- settlements
- payouts

Each area that the description mentions, from payments through payout history, has matching tools in this set of 24.